**Most of my Claude calls from PHP should bail out fast, but one needs a full minute. How do I set both limits?**

Use the `timeout` request option of the Anthropic PHP SDK in two places. Its value is in seconds, and it replaces the 10-minute default that applies to non-streaming requests.

```php
use Anthropic\Messages\Model;
use Anthropic\RequestOptions;

$client = new Client(requestOptions: RequestOptions::with(timeout: 20));

$result = $client->messages->create(
    maxTokens: 1024,
    messages: [['role' => 'user', 'content' => 'Hello, Claude']],
    model: Model::CLAUDE_OPUS_5_6,
    requestOptions: RequestOptions::with(timeout: 60),
);
```

The client line makes 20 seconds the default for all requests, while the `create` call allows 60 seconds for that request only. Timeouts are among the errors that the SDK retries by default, up to two times.